**One plugin for tracking and doing litigation work**

A litigator might need a privilege log one day, a patent or civil claim chart the next, then a chronology, depo prep or a draft brief, all while keeping track of matters, deadlines, holds, demands and outside counsel. In Claude Cowork a single plugin addresses both kinds of work and adjusts to solo, firm or in-house practice. It is called Litigation Legal, and it belongs to a set of twelve plugins organized by legal practice area.